A drone-survey company's flight-planning agent calls a wind tool and an airspace tool in a loop on Claude Fable 5.2. A shared helper function in its codebase strips out any content with no text in it before messages are stored, on the theory that blank items are clutter.

Some of what that helper deletes are `thinking` blocks, the blocks that carry the model's thinking in a Messages API response. With Claude Fable 5.2, all of them go back to the API on every turn, unchanged, and a block that looks empty is no exception.

The developer exempts `thinking` blocks from the filter and stops trimming or reformatting them. In the tool-use loop, the request that delivers the wind and airspace results also includes the `thinking` blocks from the model's turn, exactly as they were received.